**Q: I assumed MCP would deprecate sessions gradually, with a version or two where both styles work. How long was the grace period?**

None was planned. SEP-2567 (created 2026-03-11, Final status) specified a clean break for the Model Context Protocol: sessions are removed in the next spec version, with no deprecation window.

Servers that rely on session-scoped state are not forced to switch immediately, though. They stay on the older protocol version until they have migrated to explicit handles, the server-minted IDs (for example a `basket_id` returned by `create_basket()`) that the model passes to later tool calls. The SEP is a historical record of the accepted design, so consult the current MCP specification and its changelog for authoritative requirements.